`CLAUDE.md`, the contributor guide of the Anthropic SDK for Python, sets a rule for helper functions in its style notes, and the rule turns on how often the logic is used. A helper that has only one caller gets inlined, meaning its logic moves into that caller. When the same logic appears twice, the guide says to keep one helper for it.